**Scheduled task for a vendor risk first pass**

A scheduled task in Claude Cowork can run `/vendor-risk`, a custom vendor review skill you saved earlier, on new vendors. Give Claude access to the whole Vendors folder, then open Scheduled in the sidebar or ask Claude:

```
Set up a scheduled task for weekdays at 9am: check Vendors for any new risk-review folder, run /vendor-risk against the docs inside, and write the scored memo and mitigation list to that folder.
```

For the task to use a folder on your computer, keep the computer on and awake with the Claude desktop app open.